**AI diligence statements depend on people feeling safe**

AI diligence statements, in which a person openly describes AI's role in their work and takes responsibility for the result, only work when people feel safe writing them. Disclosure can feel risky for several reasons: unclear policies, judgment from colleagues, or fear that admitting AI use lowers the perceived value of the work. Under those conditions people will either stop using AI or stop being honest about using it. Anthropic's AI Fluency guidance regards both outcomes as worse than transparent use.